**When could Python code first use agent skills?**

Working with agent skills through Anthropic's Python library became possible in mid-October 2025. The release published on 2025-10-16 added that support at the API level, and its number was 0.71.0. It followed 0.70.0 by one day and preceded 0.72.0 (2025-10-28), which let context management clear thinking. For agent skills in the Python SDK, 0.71.0 is the starting version.